**Q: Got an `overloaded_error` event in the middle of a Claude API stream. What's the HTTP status equivalent?**

It is 529. A reference answer in the evaluation set of Anthropic's Claude Cookbook guide on retrieval augmented generation (RAG), published July 2, 2024, states that an `overloaded_error` event in a Claude API stream would normally correspond to HTTP status code 529 in a non-streaming context. The same condition therefore has two appearances: an `overloaded_error` event when you stream, and normally a 529 status when you do not. If your application makes both streaming and non-streaming calls to the Claude API, its error handling needs to recognize both forms.